**Questions about Claude Fable results on Anthropic's coding-agent tests**

*Which test do these numbers come from?*
They come from an Anthropic-internal agentic-coding benchmark of 370 repository tasks. Each repository's own tests decide whether an attempt passes. The Claude API figures used a plain API agent with output capped at 128,000 tokens, and every dollar amount is the cost of one attempt, whether it passed or failed.

*How did Claude Fable 5.1 do with no other model involved?*
The released Claude Fable 5.1 ran on October 7, 2026, at `high`, which is its default effort (effort is the setting that exchanges cost for intelligence). It solved 317 of the 370 tasks, or 85.7%, with a single attempt at each.

*And Claude Fable 5.2?*
Also with one attempt per task, Claude Fable 5.2 reached 88.9% at `low` effort for $1.05 USD per attempt. At `high`, its default on the Messages API, it reached 93.5% for $5.39 USD. The higher setting added 4.6 points at about five times the price, and the `low` score was already above the Claude Fable 5.1 score at `high`.

*Is Claude Fable 5.2 at `medium` as cheap as Claude Opus 5.5 at `medium`?*
No. Claude Opus 5.5 at `medium`, its default, cost under two thirds as much per attempt as Claude Fable 5.2 at the same setting. The Fable 5.2 side of that ratio is a single run, in which 369 of the 370 tasks were scored after one setup-check failure.

*How much weight can the Fable figures bear?*
Each rests on one attempt per task, whereas Claude Opus 5.5 at `medium` had five attempts per task.